# Self-test: true or false about PHP streaming on the Claude API

Each statement concerns the Anthropic PHP SDK and its `MessageAccumulator`, the class that collects the events of a streamed response into a final message. Decide whether it holds, then read the answer.

**1. "A streamed request can offer tools, and malformed tool input still needs a check in application code."**
True. `createStream` accepts `tools: $tools`, and the accumulator parses the tool input that streams in. Input that isn't valid JSON is returned empty. A stock-lookup tool should therefore validate what it received, such as an item code, before it executes.

**2. "`MessageAccumulator::forMessages()` is the factory for every stream."**
False. It is meant for streams from `$client->messages`. A stream opened through `->beta->messages` calls for `MessageAccumulator::forBetaMessages()`.

**3. "Beta streams reuse the event classes in `Anthropic\Messages`."**
False. With `->beta->messages`, both the events and the deltas (the content fragments that events carry) are instances of `Beta`-prefixed classes found in `Anthropic\Beta\Messages`. Type checks in the loop should name those classes.

**4. "Once the stream is accumulated, `parsedOutput()` returns the structured object."**
False. On an accumulated message it is `null`. The `StructuredOutputModel` is created from the JSON in the message's text block. With a model class called `Person` and the text block in `$block`:

```php
$person = Person::fromArray(json_decode($block->text, true));
```

Statements 1 and 4 both involve JSON but behave differently. The accumulator parses tool input for the caller, whereas structured output has to be decoded from the text block by the application.